An f-string that interpolates a session ID or user ID into the system prompt gives every user a separate prefix in Claude API prompt caching, so cached content isn't shared across users. Conditional system sections fragment the cache in a similar way: each combination of flags yields a distinct prefix. Both patterns appear in this Python fragment:

```python
system = f"User: {user_id}\n{instructions}"
if flag:
    system += extra_section
```

The cache matches exact prefix bytes, which is why each variant needs its own entry.